**Someone told me the API slips extra text into the system prompt for Claude Sonnet 5.6. Am I paying for that?**

The text exists, but you aren't billed for it. The API adds a short note to the system prompt that tells Claude Sonnet 5.6 its approximate writing speed, which the model uses to make rough time estimates.

Although it's unbilled, the note does take up room: it counts toward the context window and toward any task budget you've set. You also can't avoid it. Claude Sonnet 5.6 receives the note even when your request has no system prompt, and no request parameter turns it off.